A staging server at Hannah's startup listens on a couple of different ports, and she would rather not list them. Her plan is to set the ports to null on the rule that lets Claude Tag sessions reach that server.

That shortcut is unavailable for her rule. In Update Bundle Domain, the beta Claude API endpoint that changes a Bundle Domain (a Bundle's network rule), `match.ports` is a list of port numbers, and null covers every port. However, `ports` cannot be null for an allow, meaning a rule whose `action` is `{"type": "allow"}`. Hannah has to name the ports explicitly, as numbers and as the whole list:

```json
{"match": {"ports": [443, 8443]}}
```

The same condition matters when turning a block into an allow. A change of `action` must send `ports`, `methods`, and `path_patterns`, and the `ports` value there must be a real list.